**Q: Which folders get special write treatment in Claude Code?**

Claude Code calls them protected directories. They belong to a small set of protected paths holding repository state and Claude's own configuration, and they include:

- `.git` and `.config/git`
- `.vscode` and `.idea`
- `.husky`
- `.cargo`
- `.devcontainer`
- `.yarn`
- `.mvn`
- `.claude`, with a few exceptions, such as Claude's own git worktrees under `.claude/worktrees/`

The list is longer than this: directories loaded with `--plugin-dir` and `~/.claude/dev-mods/` are protected too. What happens on a write depends on the permission mode. It's prompted in `default` and `acceptEdits`, routed to the classifier in `auto`, denied in `dontAsk`, and allowed in `bypassPermissions`.